Brand material that lives in a design tool, shared drive or wiki can become a design system once that tool is connected to Claude. Claude looks for the connector holding brand or design work, reports what it found and offers to build from it. A person with no connected tools instead answers a few short questions, which Claude turns into a draft. The card to choose is Build from connectors, in the design systems beta on Pro, Max, Ultra, Team and Enterprise plans (not Free).